Code that reads a requested or an updated session resource from the Claude API's beta Sessions Resources API can receive any one of three types:

```
BetaManagedAgentsGitHubRepositoryResource
BetaManagedAgentsFileResource
BetaManagedAgentsMemoryStoreResource
```

These stand for a GitHub repository, a file and a memory store, in that order. The set of alternatives is identical whether the resource was requested or updated. The requested session resource has the type `ResourceRetrieveResponse`, and the updated session resource has the type `ResourceUpdateResponse`.